**Reading a single review case**

When a caller wants one particular review case from Anthropic and not the whole list, the Claude platform's beta Compliance API offers a read by identifier. The caller places the case's ID where `{case_id}` stands in the path below and sends a GET request. Review cases concern messages that were flagged. This operation is named Get Review Case.

```
GET /v1/compliance/review/cases/{case_id}
```